A construction project coordinator asks which supplier was chosen for the roofing job. The choice was talked through in a chat channel and then confirmed by email, and he does not want to read the same outcome twice as though it were two findings.

Anthropic's enterprise-search plugin handles this in the deduplication step of its `search` skill. The skill has Claude do three things. It identifies the same information appearing across sources, and its own example is a decision discussed in chat and confirmed via email. It groups related results together instead of showing duplicates. It prefers the most authoritative or complete version.

For the coordinator, the chat discussion and the confirming email are treated as one piece of information and grouped, with preference given to whichever version is more authoritative or more complete.